A streaming service still has its early trial link between Claude and the content catalog running on Kubernetes. An engineer is about to point the Argo CD application at the newest chart, trusting that something will refuse if the versions clash. For a Claude Enterprise MCP tunnel, that trust is misplaced.

Helm chart 3 must not be deployed over a research preview install of chart 2. With Argo CD, or with `helm template` output that gets applied to the cluster, nothing stops chart 3 from replacing that install. The engineer first checks the install named in the command against the list of earlier versions. If it runs chart 2, he leaves its chart alone. Such a tunnel is replaced with a new install next to it, named `mcp-tunnel-3`.